At a game studio on Claude Enterprise, engineering manager Dario cares mainly about how Claude Code is configured for his developers. A colleague in IT looks after Claude Cowork. They want to split a settings review by product without missing the settings pushed out through device management.

The security center, found under "Security posture" in Organization settings, is already arranged that way. Its controls, the individual settings it reviews against Anthropic's recommended configuration, fall into four groups: Org, chats, Cowork and Claude Code. Every group carries a separate count of controls that passed, so Dario can read the Claude Code tally while his colleague reads the Cowork one.

The groups also reach past the admin pages. Each covers Organization settings together with settings managed through device management or Claude Code managed settings. Those outside settings can't be read by the security center, so a person attests to them instead.